**Q: A colleague told me Claude Opus 5.5 writes its responses faster than Opus 5, not just more cheaply. Is she right?**

She is right, going by Anthropic's figures. Anthropic says Claude Opus 5.5 generates output more than 30% faster than Claude Opus 5, alongside input and output prices that are 20% lower. The speed claim concerns output generation, meaning how quickly the model produces its tokens. Don't confuse it with fast mode, a separately priced research preview that runs up to 2.5x faster in Claude Code and on the Claude Platform. The "more than 30%" number is Anthropic's comparison between Opus 5.5 and Opus 5.